No tool call test should start while any host still lacks the new server certificate. This applies to a multi-host MCP tunnel in Claude Enterprise on Docker Compose that is adopting a certificate authority (CA) that setup added. The certificate reaches the other hosts by being copied, one copy per host, as part of the step that serves the new certificate. The hosts that need the copy are the added hosts, meaning those you added beyond the first host. An install with no added hosts skips the copy.